**`askUserQuestionTimeout` in Claude Code**

`askUserQuestionTimeout` lets an unanswered `AskUserQuestion` dialog, where Claude asks you to choose among options, auto-continue after a period of idle time. On timeout, Claude Code submits whatever options you had already selected. Set it when you step away and want Claude to continue without you. The value is a string: `"60s"`, `"5m"`, `"10m"`, or `"never"`. With the default, `"never"`, questions wait until you answer them.

```json
{
  "askUserQuestionTimeout": "5m"
}
```